**Q: Claude's browser use tool sent click, type and Enter in one turn, and the click failed. Should I still try the other two?**

No, stop at the first failure. Claude planned the later calls assuming the earlier ones would succeed, so the browser use toolset (`browser_toolset_20260801`) has a halt rule for such turns.

Answer the failed click with `is_error: true` and text describing what went wrong. Skip every later block in the turn, but still answer each with `is_error: true` and the exact text `Not executed: an earlier action in this turn failed.` The result for the skipped `type` call would be:

```json
{
  "type": "tool_result",
  "tool_use_id": "toolu_01Ez4kLb1nQ2vXo8sJ9pWm3c",
  "toolset_name": "browser",
  "content": "Not executed: an earlier action in this turn failed.",
  "is_error": true
}
```

The `key` call gets the same text under its own `tool_use_id`.